**Q: I cache approvals by site so people aren't asked twice on the same domain. Any edge cases in the browser toolset's `confirm`?**

One to handle: URLs you can't tie to a site. With the Anthropic TypeScript SDK's beta browser toolset (`browser_toolset_20260801`), the `confirm` callback learns the page from `ctx.tabURL`, the target tab's URL in the driver's last report. If you remember approvals per site, ask the person again whenever that URL is missing or has no host.

A missing (`undefined`) URL means the page is unknown, which happens on the first call or for a tab the report doesn't list. Hostless URLs include `about:blank` and a browser error page.